**I have a long-running Claude Code session I keep going back to on my Android phone. Is there a way to make a link that drops me right into it? And what happens if I get the ID wrong?**

Put the session's ID after `claude://code/`:

```
claude://code/{session-id}
```

Replace `{session-id}` with the real ID, and the Claude mobile app opens that existing Claude Code session. The link works the same way on Android and iOS. If the ID is unknown, you land on the Code tab's session list instead. As with every `claude://` Code link, the account needs Claude Code access; without that access, the link won't work.